A team behind a Claude-powered code-review bot already has an eval that writes into its own results folder. They want to start improving the score round by round and wonder whether they must reorganize everything first.

They do not. The `/claude-api hillclimb` workflow, which repeatedly changes an app and reruns a fixed eval, keeps an existing results directory and file layout from a prior eval. What matters is the data each run produces for every case: the full transcript, `model`, `usage` and the grade dict, all taken from the same model call. So the team's check is on content. If their runner graded one call but saved the transcript of a second call, it would miss the requirement. The default layout under `.claude/hillclimb/<flow-name>/` is meant for starting fresh.